Someone maintaining a community theatre's scheduling tool expects every call to Claude Platform to return a parsed object with getters. Fetching a file is the first case that doesn't fit, and they ask two things: what goes in, and what comes out?

In the Anthropic Java SDK, `client.files().download(...)` takes either the file's ID as a string or a params object. Both forms return a binary `com.anthropic.core.http.HttpResponse`, the type that the SDK uses for API responses that aren't necessarily parsed as JSON. Since the scheduling tool already has the ID, the string form is enough:

```java
import com.anthropic.core.http.HttpResponse;

HttpResponse response = client.files().download("file_abc123");
```

The alternative is `client.files().download(params)`. Either way, the content is reached through `response.body()`, which the tool can copy to a file with `Files.copy(...)` or send to an `OutputStream` with `transferTo(...)`.